# The UI Toolkit Preflight Runbook in the Zoom Plugin

The anthropics/knowledge-work-plugins repository on GitHub includes a partner-built Zoom plugin, a Claude plugin for planning, building and debugging Zoom integrations. One of its files, `skills/ui-toolkit/RUNBOOK.md`, is titled "UI Toolkit 5-Minute Preflight Runbook". It is a checklist to run before deep debugging, and its purpose is to catch the most common failures of the Zoom UI Toolkit quickly.

The runbook is explicit about its own status. In the agent-skill standard, the entrypoint of a skill is `SKILL.md`, a file that also serves as a navigation convention for larger skill docs. The runbook is a different kind of document: an operational convention that is recommended, but not a required skill file.

It also draws a boundary around when the UI Toolkit is the right tool at all. Its SDK selection guardrail assigns the UI Toolkit to projects that want a low-code, prebuilt Video SDK UI, and assigns the raw Video SDK to projects that need full custom rendering and control.

For teams already on the UI Toolkit, the runbook offers a fast decision tree that links three symptoms to likely causes. A session that won't join points to an invalid or missing JWT (the token that the toolkit needs from the Video SDK side) or to bad session config. A partially broken UI suggests missing CSS or unsupported feature config. An app that works locally but fails in production points to a basePath or proxy mismatch.